`"node"` is the Jest environment that the Anthropic TypeScript SDK supports. Jest appears among the SDK's supported runtimes from version 28 upward, and only with that environment. The `"jsdom"` environment is not supported at this time. Tests that use `@anthropic-ai/sdk` to reach the Claude API therefore have two requirements to meet: Jest 28 or greater, and `"node"` selected as the environment.